**Moving from raw HTTP to the Claude client SDK: how does error handling work there?**

*I used to branch on status codes myself. Now I'm calling `client.beta.messages.create` in Python and want to do this properly.*

The client SDK provides typed exceptions, so your Python code can handle Claude API failures by exception type. The reference to work from is the errors page at https://platform.claude.com/docs/en/api/errors. It explains the HTTP status codes that the API returns, the shape of an error response and request IDs, along with handling errors through those exceptions. Because you're in the `client.beta` namespace, which calls the API with beta features enabled, plan for one failure in particular: an invalid name in `betas`, or a beta that your organization can't access, yields a `400` of type `invalid_request_error`.